Tomás maintains a game engine's asset tools and plans to port them to another language while also splitting the monolith into new modules with new data structures. He wonders whether he can still check his porting rules by comparing two trial translations.

The Claude Code Migration Kit from Anthropic says its stress-test prompt, `prompts/03-stress-test.md`, does not fit his project. It is valid only for structure-preserving migrations, which the kit's README describes as same architecture, same data structures, new language. The prompt runs a bakeoff, in which one translator follows the rulebook and another ports the files natively without it. When the architecture is changing, the prompt warns, "the bakeoff measures your redesign, not your rules." Tomás is pointed to the README heading "If you're redesigning" for what changes in his case.